**Q: New to this. With the Managed Agents MCP server from claude-quickstarts, am I right that the token reaches all the agents in my workspace unless I restrict it somehow?**

That's right. The setting that controls this is `ALLOWED_AGENT_IDS`, a variable that was added when the example moved from `cma-mcp` in claude-cookbooks to `mcp-server-typescript` in claude-quickstarts.

Left unset, the server's bearer token reaches every agent in the workspace, which matches how the old version behaved. To narrow that, set `ALLOWED_AGENT_IDS` to a comma-separated list, and the server is limited to the agents on that list. Anyone migrating from the old version who doesn't set the variable keeps the same workspace-wide reach as before.